Elena, a platform engineer, is running Claude's Slack sessions on her company's own machines. To save resources she planned one long-lived container that handles several conversations and keeps its disk across restarts.

That design should change. When Claude Tag uses a self-hosted environment, give each session its own container. Run each runner process in a fresh container or VM that's destroyed when the process exits, and start it with these flags:

```
--capacity 1 --drain-grace-sec 0
```

The value `0` is already the default for `--drain-grace-sec`, so Elena should leave it as it is. She also shouldn't reuse a filesystem between runner restarts. Shared containers leave behind session transcripts and Claude Tag memory, which a later session on the same container or disk can read and change. Anthropic strongly recommends one fresh container or VM per session.